**Q: I'm new to this. What am I supposed to test my Claude prompt on? Just whatever comes to mind?**

Test it on inputs that resemble real use. Step 2 of a prompt evaluation workflow for Claude is creating an eval dataset: a collection of sample inputs that represent the types of questions or requests your prompt will handle in production. Each input gets interpolated into your prompt template, filling a placeholder such as `{question}`.

For a general question-answering prompt, Claude Academy's example dataset holds three questions:

- "What's 2+2?"
- "How do I make oatmeal?"
- "How far away is the Moon?"

For your own application, choose inputs that match what your users will actually send, since those records are what the prompt gets scored on.